**Q: `smart_reports_attribution_enabled` is missing from the settings I got back from the Compliance API. So it's off, yes?**

Not necessarily: its absence does not mean the setting is off. In the response from the Claude Compliance API's `GET /v1/compliance/organizations/{organization_id}/settings` endpoint, `smart_reports_attribution_enabled` can be omitted when the API key used for the request was not created in the requested organization.

Check where your key was created before drawing a conclusion. If it came from an organization other than the one named by `{organization_id}`, that can explain the gap. Code that reads the `settings` array should avoid treating a missing `smart_reports_attribution_enabled` entry as a disabled setting.